**I want a delete button that can be undone. I tagged a session `"__hidden"` because I heard that hides it, but `list_sessions()` still returns it. What did I miss?**

The filtering is your app's job. Tagging a session `"__hidden"` is a common soft-delete pattern with the Claude Agent SDK for Python (v0.1.51 or later): you leave the transcript file in place, so the data stays recoverable, and you skip the tagged sessions in your own list view.

```python
from claude_agent_sdk import list_sessions, tag_session

tag_session(session_id, "__hidden", directory=DEMO_DIR)

visible = []
for s in list_sessions(directory=DEMO_DIR):
    if s.tag == "__hidden":
        continue
    visible.append(s)
```

`DEMO_DIR` is the project directory. To undo the delete, clear the tag by passing `None` to `tag_session()`, and the session passes your filter again.